Getting to a first answer with the Windsor.ai for E-commerce plugin for Claude involves a sign-in to the Windsor.ai e-commerce MCP server and a connection to platforms such as Klaviyo, BigCommerce, WooCommerce, Amazon Seller Central or Shopify. Reconnecting a platform is part of the same job. The plugin assigns this setup work to the skill named `ecommerce-get-started`.